Tabletop campaigns run long, so a game master app summarizes old turns once the conversation reaches a certain size. One evening the summary arrives while a slow dungeon map generation is still in progress, and the developer wonders whether the session can stay on its message thread.

The app combines three features of the Claude Messages API: compaction at a token threshold, which produces a `compaction` block; async tools, whose calls keep running and accept results later; and message threads. If an async call is still running at a `compaction` block, send the conversation without `thread`. Starting a fresh thread at the block isn't a way around this, because a late result (one sent after the call's first result) on such a thread is expected to return a 404 error.

Also keep the messages that come before the block, even after the call ends, so that the map call can still accept results.